**Q: The dev machine I use has a Claude API key exported globally, and I can't change that setup. How do I make `ant` use my own signed-in profile anyway?**

A: Name the profile with the `--profile` flag:

```bash
ant --profile work models list
```

In the latest version of `ant`, API requests made with `--profile` ignore both `ANTHROPIC_API_KEY` and `ANTHROPIC_AUTH_TOKEN`, as long as you don't pipe a key or token to the command. Activating the profile or setting `ANTHROPIC_PROFILE` won't do it, since those two variables take precedence over both.

Expect one more effect if the machine also sets `ANTHROPIC_CUSTOM_HEADERS`: under the same conditions, requests drop any `Authorization` or `X-Api-Key` line found in that variable.